**Q: I'm new to this codebase and trying to make sense of the files in each folder under `test/fixtures/aws-sigv4-suite` in anthropics/sandbox-runtime. What is each one, and do the tests read all of them?**

Every test vector directory in these AWS Signature Version 4 (SigV4) fixtures holds five files, where `<name>` is the vector's name:

- `<name>.req` is the raw HTTP request to sign.
- `<name>.creq` is the expected canonical request.
- `<name>.sts` is the expected string to sign.
- `<name>.authz` is the expected Authorization header.
- `<name>.sreq` is the expected signed request.

One file is the input and the other four are expected outputs. The tests do not read all five: the `.sreq` file is present in each directory but is not consumed by the Sandbox Runtime repository's tests.